A consultant's company-issued Mac runs endpoint security software that blocks NVIDIA OpenShell's binaries, and he still wants to try the per-session policy sample on it.

The `openshell-policy/` demo in Anthropic's `claude-quickstarts` repository covers this case. Its README has a part titled "Running the gateway in Docker", which runs the OpenShell gateway in a container and everything else through `scripts/ops`.

Under that setup, the commands that need his API credentials take the setting below:

```
OPS_ANT_PROFILE=1
```

Those commands are `make demo`, `make reviewer`, and `agentpolicy stop` or `agentpolicy resume`. `make dispatcher` never takes it. If `resume` says it is `not checking the Managed Agents API for stuck work items`, the process has no API credentials; he completes `ant auth login` and runs it again under `scripts/ops` with `OPS_ANT_PROFILE=1`.